The Claude healthcare solutions page from Anthropic highlights four use cases. The first is prior authorization, and the second is insurance claims appeals processing. The third is care coordination and patient messaging triage. The fourth is ambient scribing for clinical documentation, illustrated by a clinical note generated from a visit recording. Each use case comes with a short description of what Anthropic says Claude does in that workflow.